To benchmark a company against both public and private peers, an analyst can have Claude draw on PitchBook for M&A transactions and private company fundamentals, and on FactSet/CapIQ/Daloopa for public fundamentals. The result is an Excel spreadsheet holding peer financials and valuation multiples, alongside a write-up explaining why those peers were chosen and what the key insights are. The benchmarking tables of multiples and operating metrics auto-refresh with live data. This work is handled by the comps analysis Skill in Claude for Financial Services, a research preview open only to users who sign up on the waitlist.